Tom administers an internal support bot built on the Claude Agent SDK. He has two wishes that he keeps mixing up: some built-in tools should be invisible to Claude, and some visible tools should run without an approval step.

The SDK treats these as two layers, controlled with the `tools`, `allowedTools` and `disallowedTools` options.

Availability is whether a tool appears in Claude's context. He changes it with the `tools` option, or by listing a bare built-in name such as `"Bash"` in `disallowedTools`.

Permission is whether Claude Code approves a call when Claude makes it. He changes it with `allowedTools`, or with a scoped `disallowedTools` rule such as `"Bash(rm *)"`.

In TypeScript, he covers both wishes:

```typescript
options: {
  mcpServers: { weather: weatherServer },
  tools: ["Read", "Grep"], // availability
  allowedTools: ["mcp__weather__get_temperature"] // permission
}
```

Here only `Read` and `Grep` remain among the built-ins, and calls to his custom temperature tool are pre-approved.